An agent whose advisor is Claude Fable 5.1 or Claude Opus 5.6 needs a new advisor when its executor moves to Claude Fable 5.2 or Claude Mythos 5.2, the models for demanding reasoning and long-horizon agentic work. Those two executors, meaning the models that run the task, take guidance only from Mythos 5.2 (`claude-mythos-5-2`) or Fable 5.2 (`claude-fable-5-2`). The limit comes from the pairing rules of the advisor tool, a beta Claude API feature, which rejects other pairs with `400 invalid_request_error`.